**We keep bumping into rate limits on long Claude conversations. Would switching to message threads give us more headroom?**

No. Message threads (beta, on the Claude Messages API) leave rate limits as they are, and pricing stays the same too. A thread lets the API keep the conversation server-side briefly so that follow-up requests send only new messages. That buys you two things: request bodies stay small, and time to first token stays lower and steadier while the conversation lengthens. Adopt threads if upload size or the wait for the first token is your problem. If the problem is your limits or your invoice, a thread won't move either number.